**A research assistant searches five times with a blank activity feed**

A research agent on the Claude API issues one tool call after another, and its activity feed, which prints only `text` blocks, stays empty. On models that write notes between tool calls, the notes aren't delivered as text. They arrive in thinking blocks, which hold no text by default. The feature that the application needs to show is called progress updates.